**Which version of the legal text was accepted for an allowlisted extension**

When a legal attestation such as "safe_for_phi" accompanies the addition of a desktop extension to an organization's allowlist, the Claude Compliance API feed (`GET /v1/compliance/activities`) keeps a digest that tells one version of the accepted text from another. Treat it as the client's own report: the digest comes from the client of the actor who made the change, and no check against a known document backs it. The field is `content_hash`, found in the `attestations` entries of `desktop_extension_allowlisted`.